Data quality issues are to be flagged immediately, at the very start of building a financial data pack. At that stage Claude reaches the material through uploaded documents, MCP server data or a web search for public filings. It finds the financial statements, which typically cover 3-5 historical years, records the fiscal year end date, and checks whether management projections are included. These tasks make up the "Analyze source data" step in Phase 1 of datapack-builder, a skill in the anthropics/financial-services GitHub repository.